**Registering a tunnel's CA certificate from the terminal**

The internal tool that normally uploads certificates at Hana's publishing house is down, and she needs to make the same call by hand for an MCP tunnel.

Her existing integration uses Create Tunnel Certificate on the Claude Admin API, and curl can reproduce it. She sets `TUNNEL_ID` and `ANTHROPIC_API_KEY`, then writes the PEM's line breaks as `\n` inside the JSON string:

```bash
curl https://api.anthropic.com/v1/organizations/tunnels/$TUNNEL_ID/certificates \
    -H 'Content-Type: application/json' \
    -H 'anthropic-version: 2026-10-21' \
    -H 'anthropic-beta: mcp-tunnels-2026-05-19' \
    -H "Authorization: Bearer $ANTHROPIC_API_KEY" \
    -d '{"ca_certificate_pem": "<PEM certificate with \n line breaks>"}'
```

The beta header is required, and the PEM must hold exactly one certificate with no private-key material. This endpoint is deprecated and will be removed after a migration window; new integrations should use `/v1/tunnels` on the Claude API.